**Q: Can Claude Code telemetry separate MCP tool calls from the built-in ones?**

It can. Every `claude_code.tool_decision` event, the OpenTelemetry event for tool permission decisions, has a `tool_source` attribute that states the tool's provenance. It is always present and comes from a closed set of three values authored by the CLI:

* `"builtin"` marks the CLI's own tools.
* `"mcp"` marks MCP (Model Context Protocol) servers generally.
* `"sdk_host_builtin_mcp"` marks a server that Claude Desktop provides in-process, in a session Claude Desktop owns. This includes connectors and servers a user added in the app.

A filter on `"mcp"` alone will miss the calls labeled `"sdk_host_builtin_mcp"`, so include both values when you want all MCP activity.